Someone who wants to set up Facebook and Instagram advertising, adjust it, and get reports on it while working in Claude can find a plugin for that job in the Claude marketplace. It appears under the Marketing category and also under APIs. The developer is Markifact, and the plugin is listed as Meta Ads by Markifact.